Writing the help text for a bedtime-story app, a developer wants to say accurately whether the stories are marked as machine-written. The app calls Claude Haiku 4.5 and sets `top_k` to a custom value for variety.

The Claude Platform release notes of November 16, 2026 announced that text generated by Claude Opus 4.6, Claude Opus 4.5, Claude Sonnet 4.5, and Claude Haiku 4.5 carries Anthropic's text watermark on supported platforms. The Help Center article [How Claude marks AI-generated content](https://support.claude.com/en/articles/16266773-how-claude-marks-ai-generated-content) lists those platforms.

There is an exception that applies here. If a request to one of these models sets `temperature`, `top_p`, or `top_k` to a non-default value, the text might not carry the watermark. The developer can either leave all three at their defaults on a supported platform, or avoid promising that every story is watermarked.